# Change request: route a Python worker to Claude Platform on AWS through PrivateLink

**Scope.** A worker in a VPC calls a Claude Platform on AWS workspace in `us-east-2`. This change adds an AWS PrivateLink connection.

**Network work.** Create an interface VPC endpoint in `us-east-2`, because the endpoint belongs in the workspace's region. Give it this service name and enable private DNS:

```text
com.amazonaws.us-east-2.aws-external-anthropic
```

**Application work.** The base URL stays as it is. Its hostname, `aws-external-anthropic.us-east-2.api.aws`, is the service's private DNS name, and with private DNS enabled it resolves to the new endpoint inside the VPC. The worker's host sets `AWS_REGION` for other software, so the Python client (in beta) overrides it at creation:

```python
from anthropic import AnthropicAWS

client = AnthropicAWS(aws_region="us-east-2")
```

The equivalent setting is `awsRegion` in TypeScript and PHP, `AWSRegion` in Go, `.region()` in Java and Rust, and `AwsClientOptions.AwsRegion` in C#.

**Risk: mixing up names.** The endpoint service name is not the hostname. It also differs from the SigV4 service name, `aws-external-anthropic`, and from `aws-external-anthropic.amazonaws.com`, the service principal that appears in key policies for customer-managed encryption keys.

**Verification.** Send a signed cURL request from inside the VPC. If a generic signature-rejection error comes back, check two values. The signing service must be `aws-external-anthropic`, and the signing region must equal the region in the URL. The error does not say which one is wrong.